**Q: My LegalZoom Virtual Mail inbox is a bit of a pile, honestly. If I use it through Claude, can I tidy it up and see what's pending, or is it only for reading letters?**

You can do more than read. LZ Virtual Mail, the Claude Marketplace listing for LegalZoom Virtual Mail, lets you organize your digitized postal mail with folders and tags from inside Claude. It also lets you review the status of your mailbox and any alerts, and check the progress of mail-handling requests. That last part is useful because physical mail requests may require processing time. Some features depend on your account, plan, verification status and the actions available for each mail item.